**Comparison: `srt proxy` versus the library in the Anthropic Sandbox Runtime**

The Anthropic Sandbox Runtime (srt), a beta research preview, enforces filesystem and network restrictions on processes. Two of its modes differ in who runs the workload and who approves traffic.

**`srt proxy`.** This mode starts srt's HTTP proxy alone and has no sandboxed child. It is meant for a host that runs the workload somewhere else. The same thing is available as `srt-proxy`, a single-file executable produced by `bun run build:srt-proxy`. The host hands in a listening socket, and the proxy accepts on it and terminates every CONNECT in-process. A request is forwarded only if a separate decider process allows it, and the proxy reaches that decider over another inherited descriptor. The file `docs/srt-proxy.md` describes the command line, the decider protocol and the security model.

**The library.** Here your own program launches the sandboxed command:

```typescript
import {
  SandboxManager,
  type SandboxRuntimeConfig,
} from '@anthropic-ai/sandbox-runtime'
import { spawn } from 'child_process'

// config is a SandboxRuntimeConfig with network and filesystem rules
await SandboxManager.initialize(config)
const sandboxedCommand = await SandboxManager.wrapWithSandbox(
  'curl https://example.com',
)
const child = spawn(sandboxedCommand, { shell: true, stdio: 'inherit' })
```

`initialize` starts the proxy servers. Calling `SandboxManager.reset()` afterwards is optional, since cleanup happens automatically when the process exits.

In library mode, custom decision logic is a function, not a process. `initialize` takes an optional second argument, a `SandboxAskCallback`, which receives `{ host, port }`. It is consulted only for a destination left undecided by `network.deniedDomains`, `network.allowedDomains` and any per-command allow list (an extra list attached to one invocation). Under `network.strictAllowlist` it is never consulted, and when no callback exists, an undecided destination is denied.